# Three Roles Compared: Who Uses litigation-legal, and for What

The README of the Litigation Counsel Plugin (`litigation-legal`), in Anthropic's anthropics/claude-for-legal repository, names three kinds of user. GC means general counsel.

| Role | Primary use |
|---|---|
| In-house litigation counsel | All of it: intake, triage, status, history, briefings |
| Associate GC / Deputy GC | Portfolio oversight, board reporting rollups |
| GC | Quick status on the portfolio, deep dive on any one matter |

These uses differ in breadth, and so do the plugin's commands.

**Across the portfolio.** `/litigation-legal:portfolio-status` returns a rollup showing how risk is distributed, which deadlines are coming up and which matters have gone stale. `/litigation-legal:oc-status` also spans the portfolio, drafting the weekly emails that ask outside counsel (OC) for status. If a Gmail MCP server is available and authenticated, those emails become Gmail drafts. Otherwise they are written as markdown drafts in `oc-status/[YYYY-MM-DD]/[slug].md`.

**On one matter.** `/litigation-legal:matter-briefing [slug]` goes deep on a single matter. The result is meant to be ready to read before a call with the GC or with outside counsel.

**On one incoming document.** Triage appears in the in-house litigation counsel row, and two commands triage inbound papers. `/litigation-legal:demand-received [path]` takes a demand letter and supplies an options analysis, a portfolio cross-check and a hand-off to matter or demand intake. `/litigation-legal:subpoena-triage [path]` takes a subpoena and covers classification, scope/burden/privilege, an objections framework and a compliance plan.